**We've upgraded one of our three egress gateways for self-hosted Claude Managed Agents. Can I start replacing the credentials that have `%25` in them?**

Not yet. Finish the other two first. Replacements should go in only after every egress gateway is upgraded; otherwise the new values can be exposed just as the old ones were.

You can use the time to build the full list. In deployments with the egress gateway, the affected items are `environment_variable` credentials whose value either contains `%25` or ends in `%2`. Sandbox code could read those values, and an exposed secret stays valid until you replace it, so don't let the task slip once the last gateway is done.